**I'm new to the Claude plugin marketplace and noticed a "Verified" label on the Resend plugin. I assume that means Anthropic checked who the developer is. Is that right?**

That reading is correct. The Resend plugin carries the Verified developer tier in the Claude plugin marketplace, and the marketplace explains the tier this way: "Verified plugins come from developers whose identity Anthropic has verified." So the label describes the developer behind the plugin, whose identity Anthropic has confirmed. The Resend plugin itself is the one that supplies agent skills for sending and receiving emails with Resend and includes the Resend MCP server.